The build-agent skill's gotchas file in Anthropic's Small Business plugin has an entry titled "one skill that's really four." It warns against accepting a request such as "automate my month-end" as a single skill. A skill covering an entire month-end process breaks in ways that are hard to isolate, and a skill the owner can't debug is one they abandon. Claude should name the split, for example reconciling, chasing the gaps and writing the summary, and start with the heaviest piece.